`platform.claude.com/data-controls/compliance` is the Claude Console page that reveals whether a standalone organization qualifies for self-service Compliance API enablement. A page-not-found error there means it does not qualify, and so does a page lacking the **Compliance API** section. In an eligible organization, an organization admin does the enabling. The process is the same for a test organization as for a production one.